**Q: I'm in revenue ops and spend a lot of time figuring out which customers might leave before their contract renews. Which Agent SDK workshop breakout should I pick?**

Go with `account-intelligence/`. Among the breakouts in Anthropic's Agent SDK workshop, the exercises in which you build an agent out of pre-built tools and sub-agents, this is the one whose use case is pre-renewal account review and churn risk detection.

It is intended for people in sales ops, revenue or account management. You'll find it under `02-breakouts` in the `anthropics/agent-sdk-workshop` repository. Building the agent requires no coding: edit the component picks and system prompt in `config.py`, run the agent against the breakout's mock data, and refine from there.